A frontend developer is building an internal dashboard that shows each Claude Tag host rule with a label saying whether traffic passes or is refused. He needs to know which values to expect from the Claude API. The beta type `BetaClaudeTagBundleDomainAction` says what happens to the requests that a Bundle Domain covers, a Bundle Domain being a rule in a Bundle for allowing or blocking hosts. The type has two forms. `BetaClaudeTagBundleDomainAllow` lets the requests through:

```json
{"type": "allow"}
```

`BetaClaudeTagBundleDomainBlock` refuses the requests:

```json
{"type": "block"}
```

His dashboard can pick its label from the `type` field. More action types can be added, so his code should not assume that anything other than `"allow"` means `"block"`. A fallback for an unrecognized `type` keeps the dashboard from mislabeling a rule.